At an archaeological dig, Claude is hours into sorting the finds register for one trench when the supervisor decides this run should also reach the site's mapping server. Other trenches use the same assistant and shouldn't change, and restarting would waste the afternoon.

`sessions.update()` in Managed Agents, a beta feature of Claude Platform, fits the case. It changes `tools` or `mcp_servers` mid-session for one running session. The agent object, the shared configuration that all the trenches' sessions reference, stays as it is. Updating the agent with `POST /v1/agents/{id}` would miss the goal: running sessions keep their pinned version, and new sessions would get the change by default.

One limit applies. `vault_ids` attaches only when a session is created, so `sessions.update()` doesn't cover it. A run that needs a vault must receive `vault_ids` in `sessions.create()`.